**Case study: a quarterly board pack built from several Agent Skills**

A regional retailer produces a board pack each quarter: a spreadsheet of results, a slide deck, and a written commentary in the company's own style. The developer assigned to automate it chose `claude-opus-5-5` and split the work across Agent Skills.

**What was already available.** Anthropic supplies pre-built Skills for common document tasks involving PowerPoint, Excel, Word, and PDF files. They can be used on claude.ai, the Claude API, and some cloud platforms. The Excel, PowerPoint, and Word Skills covered the three file types, so she wrote nothing for those.

**What she had to write.** Nothing pre-built could know how the retailer defines its sales regions or words its commentary. That knowledge went into a custom Skill. Custom and pre-built Skills are the same sort of object, a modular package of instructions, metadata, and optional resources like scripts and templates, and they behave alike: once one is available in the environment, Claude draws on it automatically when it is relevant to the request.

**How the pieces fit.** Skills can be combined for complex, multistep tasks, and the board pack is one. The document Skills handle the formats, while the custom Skill tailors Claude to the retailer's domain, making a specialist out of a general-purpose agent.

**How they were attached.** The developer used the Messages API, where Skills are listed in `container.skills` and the code execution tool is included. A colleague planning a Managed Agents version noted that the mechanism differs there: skills go in the agent's `skills` array, or they are loaded from a GitHub repository mounted on the session.